**Can our Claude pilot channel be one that's shared between three workspaces in our Enterprise Grid?**

No. A channel shared across workspaces in a Slack Enterprise Grid takes its Claude Tag settings from the **Slack** page only, the page under **Claude's access > Channels** that holds settings for your whole organization. Limiting Claude to specific channels works by turning off **Respond in all channels** on that page and switching individual channels on, so a Grid-shared channel can't serve as one of the chosen channels. Pick a channel that isn't shared across workspaces.

A Slack Connect channel, shared with another company, is a different case. It can be chosen if you also set **How should Claude work in channels with guests** to **Channel only** or **Full access**.